The legacy `tasks.*` capability of the Model Context Protocol (MCP) belongs to the experimental `2025-11-25` tasks feature and is not part of the Tasks extension. Under protocol version `2026-06-30`, SEP-2663 (created 2026-04-27) says servers MUST treat a client that declares only this legacy capability as non-declaring with respect to the extension. One allowance remains. A server that supports the `2025-11-25` Tasks specification alongside the extension SHOULD keep permitting `tasks/get` and `tasks/cancel` from such clients on tasks created under the legacy flow.